**Q: I renamed my Managed Agents session and the `session.updated` event only has a title in it. Did the update wipe my agent and budget?**

No. The `session.updated` event in the beta Managed Agents API carries only the fields that changed, drawn from `agent`, `budget`, `metadata` and `title`. It is emitted when an UpdateSession request changed at least one field. Your event shows just `title` because the agent and budget were not changed by that request, so don't read it as a complete picture of the session. One exception to remember: `metadata` is also absent when an update cleared it to empty. Timing matters as well, because the new configuration applies from the next turn. The event's `processed_at` records when the update was applied.